**Provider-managed PgBouncer: how do the servers reconnect after a mode change?**

*Our provider manages PgBouncer, so I can't shut it down. I'm switching it from transaction mode to session mode before upgrading self-hosted Claude Managed Agents to 0.20.0. What do I restart?*

Restart the Managed Agents servers, immediately after the change. The same goes for anyone who reloads PgBouncer instead of stopping and starting it.

On Kubernetes:

```bash
kubectl -n cma-server rollout restart deployment -l anthropic.com/role=server
```

On Docker Compose, from the directory of the running stack:

```bash
docker compose restart cma-server
```

The Compose service is called `cma-onprem` on 0.15.0 or earlier, so substitute that name there. Skipping the restart means some API requests fail, and sessions can go unresponsive for several minutes. Once the restart finishes, start a session to check the servers.